**Document runbooks in Claude Tag**

A runbook kept as a document, such as a Google Doc of the team's settled answers, is readable by Claude Tag only under two conditions. An admin must have connected the app that holds it, and the connection's account must be able to see the document. The **Channel instructions** field on the Slack channel's Configure page then points at it:

```text
Answer requests in this channel from the team's triage runbook: <link to the runbook doc>. Read it before answering. If a request isn't covered there, mention <your on-call person's handle> so they can pick it up.
```